Farida develops a grant-writing helper for a theatre company, in which Claude works on draft files through code execution. When a file-editing step fails, she wants to show staff a specific message instead of a generic error.

The Claude Messages API gives the possible codes in `TextEditorCodeExecutionToolResultErrorCode`, which has five values:

- `"invalid_tool_input"`
- `"unavailable"`
- `"too_many_requests"`
- `"execution_time_exceeded"`
- `"file_not_found"`

Farida maps each string to its own message. She had planned to reuse her table for bash errors, but the lists are not identical. `BashCodeExecutionToolResultErrorCode` shares the first four values and ends with `"output_file_too_large"`, while the text editor type ends with `"file_not_found"`. She therefore keeps a separate table for text editor errors that includes `"file_not_found"`.